**Quick check: when a FHIR transaction that creates resources succeeds, the overall HTTP status is 200 and the 201s show up per entry. Correct?**

Correct, according to the bundle reference in the `fhir-developer` skill of Anthropic's Claude for Healthcare plugin. A successful transaction returns HTTP 200 OK with a Bundle of type `"transaction-response"`. Each created resource has an entry with its server `"fullUrl"` and a `"response"` object. That object holds `"status": "201 Created"`, a versioned `"location"` following the pattern ResourceType/id/_history/1, and a weak `"etag"` of W/"1". The Patient entry from the example reads:

```json
{
  "fullUrl": "https://fhir.example.org/Patient/123",
  "response": {
    "status": "201 Created",
    "location": "Patient/123/_history/1",
    "etag": "W/\"1\""
  }
}
```